Wen, a contractor writing an inventory script for a veterinary clinic chain, wants to print an identifier beside every place a Slack room's Claude setting can come from. For two of the six places she finds no field to print and suspects a mistake.

Her script reads the `anthropic_beta_claude_tag_slack_channels` data source of the Anthropic Terraform provider, which is in public beta. There, `items.sources.model` and `items.sources.reply_mode` tell which settings level a Claude Tag channel's value comes from. The `default` and `slack_default` levels have nested schemas that list no attributes, so there is no identifier to read.

The other four levels do carry identifiers. `slack_channel` and `slack_parent_channel` each have `slack_channel_id` (starting `slch_`), `slack_workspace` has `slack_workspace_id` (starting `slws_`), and `slack_grid_channel` has a `slack` object with `channel_id` and `workspace_id`. Wen prints only the level's name for `default` and `slack_default`.